**Q: Does every MCP server in a Claude Code subagent's `mcpServers` field require folder trust?**

No. The folder trust check targets inline servers in agent files from a project's or an `--add-dir` directory's `.claude/agents/`. Two kinds of entry load without it. The first is a string that names a server you've already configured, such as `github`. The second is an inline server whose agent definition comes from one of these places:

* your `~/.claude/agents/` directory
* the `--agents` flag or the SDK `agents` option
* managed settings

Skipping the trust check doesn't exempt a server from MCP policy, since managed-settings restrictions still apply to every subagent.